**While debugging, I'd like to print the whole claimed work item to our logs, `secret` field included. It's only for one session, so is that harmless?**

Strip that field before logging. On Claude Managed Agents self-hosted sandboxes, the work-item `secret` (`ANTHROPIC_WORK_SECRET`) is a working credential that Anthropic issues per session. It authorizes posting that session's events, and it also authorizes reading and writing the memory stores attached to the session. Being scoped to one session doesn't make it safe to spread around. The rule is to pass it only into the sandbox that serves that session. Logs are one of three places it must never end up; container images and shared volumes are the other two.